**Who sent the token, and for whom was it issued?**

An EKS federation rule for the Claude API asks two questions of a token. The sender is identified by the Kubernetes `sub` claim, such as `system:serviceaccount:inference:inference-worker`. The recipient should be `https://api.anthropic.com`, which calls for a service-account token projected for that purpose; the IRSA (IAM roles for service accounts) default token carries `sts.amazonaws.com` and must not be reused. In Workload Identity Federation both answers are written in the rule's `match` block, as `subject_prefix` and `audience`.